# Design note: keys for an inventory of agent proxy GitHub grants

**Goal.** Build a table of the GitHub repositories that each Claude Code agent proxy profile could read and write at creation, from `ccr_agent_proxy_profile_created` activities in the Compliance API feed (`GET /v1/compliance/activities`). A profile is a named, reusable bundle of access policy that administrators bind to parts of the organization.

**Profile key.** Rows use `profile_id`, for example "capp_01HX...". The `display_name` is stored as a label, because it reflects the name at creation time. The `slug` is kept for readable lookups, since it is URL-safe and unique within the organization.

**Installation key.** The optional `github_access` array has one entry per GitHub App installation, and an empty array means the profile grants no GitHub access, so it yields no rows. `github_installation_id` alone is not a sufficient key: installations on github.com and on GitHub Enterprise Server hosts can share the same numeric ID. `ghe_configuration_id` identifies the GitHub host configuration that the installation belongs to and tells them apart. It is absent for github.com installations, so the column is nullable.

```python
def installation_key(entry):
    return (entry.get("ghe_configuration_id"), entry["github_installation_id"])
```

**Repository key.** The numeric values in `repo_ids` are the authoritative identity of the read-write repositories, and access is enforced against them. The owner/name strings in `repos`, populated when `access_mode` is "list", are labels for display. They were resolved when the event was recorded and may be out of date after a rename. When a name is unavailable, `repos` holds the numeric GitHub repository ID in its place, so the loader must not assume a slash. Both arrays share one order and can be paired by position.